In `.worktreeinclude`, the file that lists gitignored files for Claude Code to copy into new worktrees, a pattern starting with `**/` has limited reach into a directory that is gitignored as a whole. Files are copied from it only when the directory itself matches the pattern, or when the first name after `**/` is one of the names in the directory's path (the latter from v2.1.239 on). For `**/.claude/skills/*.md` that name is `.claude`, so an ignored `.claude/` is reached. For other ignored directories, name the directory: write `vendor/**/config.json` rather than `**/config.json`.